At a university's teaching center, an analyst named Kwame wants an index of every meeting and webinar recap across the department's Zoom account. He had already used an unsuffixed scope to fetch one recap and assumed a matching unsuffixed scope would exist for the list. The Zoom plugin's granular scopes reference (the plugin is partner-built and lives in anthropics/knowledge-work-plugins) shows otherwise. The endpoint "List an account's meeting or webinar summaries" is mapped to two scopes only:

```
meeting:read:list_summaries:admin
meeting:read:list_summaries:master
```

No bare `meeting:read:list_summaries` appears in the table. That differs from "Get a meeting or webinar summary," which does list the plain `meeting:read:summary`. Kwame should therefore plan for the `:admin` or `:master` variant when his app lists the account's summaries.